A colleague has handed Kenji, a new DevOps hire at an online bookseller, a note with several IDs starting with `fdrl_`, `svac_` and `wrkspc_`, plus a UUID. He has to work out where each one belongs in a GitHub workflow that runs Claude Code.

They are the Workload Identity Federation inputs of the Claude Code Base Action (`anthropics/claude-code-base-action`), used when the workflow's GitHub OIDC token is exchanged for a short-lived access token. There are five:

- `anthropic_federation_rule_id` takes the federation rule ID (`fdrl_...`) and requires the `id-token: write` permission.
- `anthropic_organization_id` takes the Anthropic organization UUID.
- `anthropic_service_account_id` takes the service account (`svac_...`) that the federated token acts as.
- `anthropic_workspace_id` takes the workspace ID (`wrkspc_...`).
- `anthropic_oidc_audience` sets the audience for the GitHub OIDC token request.

Each of the five defaults to an empty string.